**Watching many event types from one MCP client**

A client that follows several subscriptions by poll or push in the Model Context Protocol (MCP) Events extension sends a request for each of them. Over HTTP/2 this costs little, because multiplexing carries the requests together. Over HTTP/1.1, any coalescing is expected to happen at the transport layer, as the protocol offers no batch form. This follows from a rule in SEP-3415 (2026-10-05): a single `events/poll` or `events/stream` request holds a single subscription.